**Q: Who names Claude Code artifacts? I'd like a better title before I send one around.**

Claude chooses the title when it publishes an artifact, the live page Claude Code creates on claude.ai from your session. It also selects a browser-tab icon that fits the kind of page, for instance a chart or a calendar. You can get a different title or icon by asking Claude for a specific one:

```text
Title the artifact "Deploy failures by service" and use a chart as the tab icon.
```

The title shows up in two places beyond the page itself: your gallery of artifacts on claude.ai and any shared links.